Injecting custom audio, video or share content into a Zoom Video SDK session on Linux, or receiving audio on a headless machine, has to be arranged before the session is joined. The Zoom plugin in anthropics/knowledge-work-plugins maps each job to an interface: outgoing share content to `IZoomVideoSDKShareSource`, outgoing video to `IZoomVideoSDKVideoSource`, outgoing audio to `IZoomVideoSDKVirtualAudioMic`, and incoming headless audio to `IZoomVideoSDKVirtualAudioSpeaker`. Its guide groups these four under the name virtual devices.